**Q: Two annoyances in the MCP Inspector. When my server's tools change I just get an indicator, and I can't see pagination because every page loads at once. Are there settings for these?**

Yes, each has a field in the server's catalog entry, and both default to `false`. Setting `autoRefreshOnListChanged` to `true` makes the Inspector refresh the tools, resources and prompts lists on `list_changed` instead of only flagging the indicator. Setting `paginatedLists` to `true` fetches the lists one page at a time instead of aggregating every page on load.

```json
"autoRefreshOnListChanged": true,
"paginatedLists": true
```

`paginatedLists` works in the web client only. The TUI, the Inspector's terminal interface, always loads every list in full.